Any active Claude model will do when the task is processing a PDF, so no special document model has to be selected. A developer can pick a Haiku model (`claude-haiku-4-5-20251001`, `claude-haiku-5-5`), a Sonnet model (`claude-sonnet-4-6`, `claude-sonnet-5`, `claude-sonnet-5-5`, `claude-sonnet-5-6`), or an Opus model (`claude-opus-4-5-20251101`, `claude-opus-4-6`, `claude-opus-4-7`, `claude-opus-4-8`, `claude-opus-5`, `claude-opus-5-5`, `claude-opus-5-6`). Also covered by Claude Platform's PDF support are `claude-mythos-preview`, `claude-mythos-5`, `claude-mythos-5-1`, `claude-mythos-5-2`, `claude-fable-5`, `claude-fable-5-1`, and `claude-fable-5-2`.